**Q: What's the process for phasing out a parameter in the Anthropic Python SDK ahead of the next major version?**

CLAUDE.md, the contributor guide of anthropics/anthropic-sdk-python, lays out four steps.

1. Keep the parameter in the signature, and keep it working.
2. Emit a `DeprecationWarning` when it's passed, with a `stacklevel` that points at the caller's line.
3. Add a `@deprecated` overload, so that type checkers flag the call too.
4. Remove the parameter at the next major, and record the removal in `MIGRATION.md`.

Callers are therefore told in two ways, at runtime and by their type checker, while their code keeps running. Raising instead of warning is reserved for cases where the old behaviour can't be honoured at all.